**Quick one: which platforms get the broad "All models" coverage for thinking titles?**

Six of them share a single entry: the Claude API, Amazon Bedrock, Claude Platform on AWS, Claude Models on Google Cloud (Anthropic managed), Claude Models on Google Cloud (Google managed), and Microsoft Foundry. On each, thinking titles (short status lines streamed while Claude thinks) are available through the Messages API, with beta status, for "All models".

Beta status means each request needs the `thinking-display-titles-2026-12-01` header, on top of streaming and setting `thinking.display` to `"titles"`. Amazon Bedrock's `bedrock-runtime` endpoint is outside this group of six. It has its own named model list, and there Claude 4.6 and earlier models might reject the header with a 400 error.